`ZOOM_ACCESS_TOKEN` and `ZOOM_REFRESH_TOKEN` are classed as runtime-only values in the Zoom Apps SDK environment variables reference of the partner-built Zoom plugin, which lives in Anthropic's knowledge-work-plugins repository. They are listed apart from the standard `.env` keys such as `ZOOM_APP_CLIENT_ID`. The reference's instruction for both tokens reads: "Generate these during OAuth flow; do not hardcode them in repo files."